**Cloud environments page and the Environment picker in Claude Tag**

Two admin pages are involved in setting up an environment for Claude Tag (Claude in Slack), and an Owner uses both.

1. On the **Cloud environments** page in admin settings, add an organization-shared environment and fill in its setup script, environment variables, and network access level.
2. Go to **Claude's access > Channels** and open the page for the scope, meaning a channel, a workspace, or **Slack** for the whole organization. On the **Advanced** tab, pick the environment in **Environment** under **Sessions**.